# Configuration review: blocking a domain across Slack in Claude Tag

**Proposed change.** An admin blocks `files.example.com` on the **Slack** page, the Claude Tag scope that covers every connected workspace and channel, and expects Claude to lose the host everywhere.

**Comment 1: two cases hold.** Agent Proxy, which blocks or forwards the requests it receives, stops covered requests when a domain entry or connector allows the host at the same scope as the block. It also stops them when the only allow is the environment's network access setting.

**Comment 2: the `#design` channel overrides the block.** Someone opened that channel's page, selected **Add** under **Claude's access**, and chose **Domain**, the option that lets Claude reach a host without a credential in that place. An allow at a narrower scope overrides a block at a wider one, so Agent Proxy forwards the requests `#design` allows. A block placed on the channel itself would behave differently. It takes effect against an allow at the same scope and against a wider allow.

**Comment 3: look beyond the host name.** Check every workspace and channel for indirect allows as well. A `*` domain entry permits the host, and so does a connector whose allowed websites include it.

**Comment 4: the fetch tool is outside this block.** In an Anthropic-hosted environment, pages that Claude opens with its built-in fetch tool follow the environment's network access setting, and the domain block doesn't apply to them.

**Before approval.** Remove the `#design` entry through its row's menu, clear other workspace and channel allows, and review the environment's network access setting for the fetch tool.